**I've heard Claude for Teachers costs schools nothing until sometime in 2028. Is that so, and what comes with it?**

Yes, for organizations that qualify. Claude for Teachers is free for qualifying organizations through July 30, 2028. It is available to U.S. K-12 schools and districts as an Enterprise offering. Anthropic says it includes premium Claude capabilities and names two examples. One is teaching skills grounded in learning science. The other is a direct connection to academic standards in all 50 states. The free period therefore has two limits: it applies to qualifying organizations among U.S. K-12 schools and districts, and it has a stated end date of July 30, 2028.